**Tool calls from a workflow run: wait for `requires_action`?**

*I've got dynamic workflows enabled on my Claude Managed Agents agent. When a run's threads need approval or a custom tool result, where do those requests appear, and should I hold off until there's a `requires_action` idle?*

They appear on the session stream, and you shouldn't hold off. A dynamic workflow run, which an agent starts for work with many pieces such as hundreds of documents, has threads of its own. In Managed Agents (beta), those threads cross-post their tool calls to the primary thread, as subagent threads do. Answer each one as its event arrives, without waiting for an idle with `requires_action`. Send `user.tool_confirmation` with `tool_use_id` for approvals, or `user.custom_tool_result` with `custom_tool_use_id` for custom tools.